Deciding which work should move to Claude Fable 5 can be done with an eval suite, a collection of model evaluations, that developers build from their own tasks. Scoping such a suite to those tasks, in a form that survives model upgrades, is one of the skills Anthropic lists for attendees of its on-demand webinar "Building on the Claude Platform: Claude Fable 5 and model orchestration patterns."